A project manager for a trial running in three countries worries that the protocol must name every person on every leadership group. Section 10.1.5, "Key Roles and Study Governance", of the FDA/NIH clinical protocol template in Anthropic's clinical-trial-protocol skill (anthropics/healthcare repository) asks for less than that.

The protocol should briefly describe any study leadership committees, such as a Steering Committee, Executive Committee or Subcommittee, along with their roles. Listing specific members is not necessary. Because her trial spans countries, another instruction matters to her: the protocol should describe country-specific administrative requirements or functions that materially affect the conduct of the study. The list of study team roles and responsibilities, covering those involved in the conduct, management or oversight of the trial, should go in the document that the template calls the MOP.